**When a connector listing exceeds what the endpoint can handle**

Repeating the same request does nothing when an organization has more connectors than the Claude Platform's beta Connectors API endpoint can list. The same holds when the `enabled` filter is applied and there are more connector tool restrictions than the endpoint can filter by. To learn whether listing without the `enabled` filter will help, read the error's message, which states it. Both situations produce HTTP status 400 with the error code `too_many_connectors`, and the details object is `BetaTooManyConnectorsErrorDetails`.